Every scenario a backend engineer wrote for his Claude Code agent begins with someone asking for it outright. He suspects he has missed cases where nobody asks but the agent is still needed.

In Anthropic's plugin-dev plugin, the agent-development skill's guide "Agent Triggering: Best Practices" advises aiming for 2-4 scenarios that span four trigger types. An explicit request is when the user directly asks for what the agent does. Proactive triggering is when the assistant invokes the agent without an explicit ask, after relevant work. An implicit request is when the user implies a need without naming the agent. A tool-usage pattern is when the agent should follow a particular tool-use pattern. So far he has covered only the first type, so he can keep one explicit scenario in the agent's "When to invoke" section and draw the others from the remaining types.